**Our shared build server records SSH sessions, and I think logins go through some wrapper script. Claude Desktop logs in, but then setup fails with `[LINE_NOT_RUN]`. Can I fix that myself?**

Start with the checks that the message itself names. If those point to the server's setup, you'll need its administrator. A `ForceCommand` wrapper, a command filter, or a session recorder can refuse Claude Desktop's commands before your shell runs them. In that case, ask the machine's administrator to let your account's commands through unfiltered.

`[LINE_NOT_RUN]` is a code in a remote setup failure message, meaning the login worked but Desktop couldn't copy Claude Code to `~/.claude/remote/` or start it there. Should the message appear again, send the administrator its full text, code included, and Desktop's logs.